**Sample onboarding letter from a platform to a customer bringing its own EFS bucket**

Hello,

Here is what to expect when your organization holds the bucket for Enterprise Frontier Safeguards (EFS) on the traffic that you send to Claude through our product.

*What you provide.* You create and hold a bucket in Google Cloud Storage or Amazon S3. You may also hold your own key, but that part is your choice and the arrangement works without it.

*What we set up.* We link a workspace to you and to no other customer, attach your bucket and any key to it, and route your traffic through it. Reviewing the Safety Cases for that traffic becomes your team's job.

*What lands in the bucket.* You will be able to read two kinds of record: Safety Cases, and Transcripts, which are readable copies of prompts and responses. A Transcript arrives only for a request that leads to a Safety Case, so please don't treat Transcripts as a log of all your traffic. The bucket also stores Sealed Safety Data, which contains our prompts and instructions from your traffic in encrypted form. Your team can't read Sealed Safety Data, though Transcripts and Safety Cases show part of that text.

*What you need to keep.* Once the workspace has used your bucket, we can't delete its storage destination. Please plan to retain three things:

1. the bucket itself,
2. your key, if you supply one, and
3. Anthropic's access to both.

Before we route any traffic, let us know which cloud provider you will use and whether you will hold a key.

Regards,
The integration team